**Worked example: renaming and retagging a vault credential with curl**

A credential in a Claude API vault has the metadata `{"environment": "staging", "team": "search"}`. It needs a new name and the `production` tag, while its authentication settings stay untouched. The beta Update a Credential endpoint handles this in one call:

```bash
curl https://api.anthropic.com/v1/vaults/$VAULT_ID/credentials/$CREDENTIAL_ID \
    -H 'Content-Type: application/json' \
    -H 'anthropic-version: 2026-10-21' \
    -H 'anthropic-beta: managed-agents-2026-04-01' \
    -H "Authorization: Bearer $ANTHROPIC_API_KEY" \
    -d '{
          "display_name": "Example credential",
          "metadata": {
            "environment": "production"
          }
        }'
```

The headers set the content type, the API version `2026-10-21`, the beta `managed-agents-2026-04-01` and the API key as a bearer token. An optional `anthropic-workspace-id` header is also accepted, though this call doesn't use it.

Of the three optional body parameters (`auth`, `display_name` and `metadata`), the request sends two. `auth`, which would hold new authentication settings, is absent because no secret is changing. `display_name` is the human-readable name and accepts 1 to 255 characters.

The `metadata` value is applied as a patch, key by key:

- `environment` is set to a string, so it is upserted and becomes `"production"`.
- `team` is omitted, so it is preserved as `"search"`.

The resulting metadata is `{"environment": "production", "team": "search"}`. Dropping `team` later requires setting that key to null in a second request:

```json
{ "metadata": { "team": null } }
```

After that patch, only `environment` remains.